When an agent asks for more access than it is allowed, a solar panel monitoring company's prototype replies with a success message and an empty token. When the agent is allowed, it hands out a token good for every company API. Both replies need changing.

The requests are Claude Managed Agents workload authorization grants (beta, available by request): short-lived JWTs that identify an agent and its organization, sent to the company's token endpoint. The authorization server has two valid answers.

If every check passes, it returns a bearer token whose audience is restricted to the request's `resource` value. That parameter carries the value from the protected resource metadata, for example `https://mcp.example.com/mcp`.

If any check fails, it returns a standard OAuth error, such as `invalid_grant` or `invalid_scope`, and issues no token.